**Writing large numbers such as `1e6` or `64_000` in Claude Code's environment**

Long runs of zeros are easy to miscount when setting a timeout, a token budget or a retry count. A value can be written as `64_000`, with an underscore separating the digits, or as `1e6`, in scientific notation. Claude Code began accepting both spellings in release 2.1.211 (July 15, 2026), which changed how its integer environment variables were read.